A release manager needs one list: everything unowned that is either a bug or high priority, with the largest items first. A single condition cannot express that. The JQL-like filter syntax specified for Canopy, the JIRA-like app in `prompts/canopy/BUILD_PLAN.md` of Anthropic's archived repository anthropics/riv2025-long-horizon-coding-agent-demo, lets conditions be joined.

The plan provides the operators AND, OR and NOT, parentheses for grouping, and `ORDER BY field ASC/DESC` for sorting. Assembled from those pieces, the manager's query reads:

```
(type = Bug OR priority = High) AND assignee = EMPTY ORDER BY storyPoints DESC
```

The parentheses keep the two alternatives together, so the unassigned condition (`assignee = EMPTY`) applies to both. `DESC` sorts descending, and `ASC` would reverse the order.